The `ncr-writeup` skill in Claude for Manufacturing relies on the ERP, either NetSuite or Infor M3, for shipments, which the plant's workbook never carries. When the ERP is unavailable, on-hand inventory can still come from the workbook, but in-transit and at-customer quantities cannot. The skill then asks about shipments and records those two locations as unverified until confirmed.